Hidden instructions inside a spreadsheet from an external source can steer an AI add-in toward extracting data, changing records, or carrying out destructive actions. Such instructions are called prompt injections. Because of this risk, trusted spreadsheets are the only ones to use with Claude for Excel, the add-in through which Claude answers questions about and edits open Excel workbooks.